Where do rollback edits for self-hosted Claude Managed Agents happen, and what needs protecting first? A Docker Compose stack is edited in the directory that it ran from before the upgrade, while a Kubernetes deployment needs its old server and sandbox values files placed at the top of the old release's archive. Before either, back up the new configuration, because a second run of the upgrade replaces it. On Kubernetes that means the new values files. On Docker Compose it means the new `.env` and `compose.config.yaml`, which may contain a secret that exists nowhere else.